Does the client retry calls, or hedge a request by sending the same call twice? On the Claude API, either habit conflicts with message threads, the feature that lets a conversation's later calls skip re-sending its history. When adding a thread to an application tuned for speed, list every latency technique it uses and test each one against two things: the rules for a thread's fields and the features a thread does not support.